**Token response fields for signing in with Claude**

The token response for signing in with Claude, a beta service on Claude Platform, is what the token endpoint `https://auth.claude.com/v1/oauth/token` returns to an app's token request. It contains `access_token`, `token_type` with the value `Bearer`, `expires_in` with the value `3600`, and `scope`, which holds the granted scopes. The `access_token` expires after 1 hour. Sign-in doesn't use that token, since the person's details are carried by the ID token, a signed JWT returned in the `id_token` field.